# Decision guide: where should a Claude Code environment variable live?

Two questions settle the choice: how long the value should last, and who should receive it. A shell assignment ends with the terminal session. An entry under the `env` key of a settings file applies whenever `claude` runs, however it was started.

**One terminal session.** Assign the variable and then run `claude`.

| Shell | Assignment |
| :- | :- |
| macOS, Linux, WSL | `export API_TIMEOUT_MS="1200000"` |
| Windows PowerShell | `$env:API_TIMEOUT_MS = "1200000"` |
| Windows CMD | `set API_TIMEOUT_MS=1200000` |

**Every shell session on your machine.** On macOS, Linux or WSL, put the `export` line in `~/.bashrc`, `~/.zshrc` or your shell's profile file. PowerShell users run `[Environment]::SetEnvironmentVariable("API_TIMEOUT_MS", "1200000", "User")`, and CMD users run `setx API_TIMEOUT_MS "1200000"`. Both Windows commands need a new terminal afterward.

**You, in all projects, regardless of launch method.** Use `~/.claude/settings.json`.

**You, in a single project.** Use `.claude/settings.local.json`. Claude Code gitignores this file when it saves a setting to it. If you create the file by hand, adding it to your gitignore is your job.

**Everyone who works in the project.** Use `.claude/settings.json`, which is checked into source control.

**The whole organization.** Use managed settings, which an admin deploys.

As an example, a developer trying a value for an afternoon can export it in one terminal. Once she wants it for herself in that repository only, it moves to `.claude/settings.local.json`, and when her teammates agree to adopt it, it moves to `.claude/settings.json`.